Thinking titles, which show a short status line while Claude thinks, are not HIPAA eligible, even though thinking itself (Claude's reasoning before an answer) is. The difference is enforced at request time. When a HIPAA-enabled organization sends a request with the beta header below, the response is a 400 error.

```text
thinking-display-titles-2026-12-01
```

The HIPAA eligibility of thinking applies to `/v1/messages` with the `thinking` field.